A recycling cooperative has a PHP member portal and a C# depot app, and both must find Claude's record for a depot's Slack channel. A developer copies a filter name from one codebase into the other, and the spelling doesn't match.

The lookups are in the Claude Tag API, a beta available only to Claude Enterprise organizations. The query parameters are spelled differently per SDK:

| Query parameter | Java | PHP | C#, Go |
| --- | --- | --- | --- |
| `slack_workspace_id` | `slackWorkspaceId` | `slackWorkspaceID` | `SlackWorkspaceID` |
| `slack_channel_id` | `slackChannelId` | `slackChannelID` | `SlackChannelID` |

List Slack Channels requires the workspace parameter, so a channel ID alone isn't enough; adding the channel parameter narrows the list to one depot's channel. List Slack Workspaces is filtered by the workspace parameter only. Both values are Slack's own IDs, and the lookup yields the API's `slch_` or `slws_` ID when the channel or workspace is set up.